Kenji adds a spending limit to his team's automated agent runs, and the request is rejected. His setup also uses several agents working together, so he wants to know what gets checked and when.

The `budget` argument of `anthropic_beta_deployment`, in the Anthropic Terraform provider, is an enforced spend ceiling copied onto each session that the deployment creates. It comes with a condition: the model of the deployment's agent must have a public list price, or the request is rejected. That model is the first thing for Kenji to check.

The check also reaches a multiagent roster, the set of agents involved. The roster is re-validated in full each time a fire of the deployment copies the cap onto a session, and this fails closed the same way. Passing validation once therefore does not settle the matter for later fires.